Phase E of Task 5 (Report Assembly) in the initiating-coverage skill is the step where Claude builds the appendices of an equity research report, planned for pages 41-50. The skill belongs to the equity-research plugin in Anthropic's anthropics/financial-services repository. Using its DOCX skill, Claude adds two level-1 headings. "Data Sources & References" lists all sources used throughout the report. "Additional Tables" holds extended financial projections, detailed assumptions tables and any supporting tables that didn't fit in the main sections.